# Decision Guide: Which Prioritization Framework Fits?

Anthropic's Product Management plugin includes a skill called `roadmap-update`, which describes four frameworks for ordering roadmap work and says when each one suits.

**If the ranking must be quantitative and defensible,** the skill points to RICE, a score built from reach, impact, confidence and effort. It handles comparison across a large backlog of initiatives well and is weaker for strategic bets whose impact is hard to estimate.

**If speed matters or data is thin,** ICE is the simpler choice. Each item gets 1-10 for Impact on the target metric, Confidence in that impact estimate, and Ease of implementation, and the three numbers are multiplied. The skill suggests it for quick prioritization of a feature backlog, for early-stage products, and for cases without enough data for RICE.

**If a release or quarter needs a scope,** MoSCoW sorts items into four groups. Must haves are non-negotiable, and the roadmap fails without them. Should haves are important and expected, though delivery stays viable if they are missing. Could haves are desirable but clearly lower priority and go in only when capacity allows. Won't haves are explicitly out of scope for the period and are listed for clarity. MoSCoW also helps in negotiating with stakeholders about what fits and in forcing prioritization conversations.

**If a team is planning together,** the Value vs Effort Matrix gives a visual 2x2 that builds shared understanding of tradeoffs. Quick wins (high value, low effort) come first. Big bets (high value, high effort) are worth the investment but need careful planning and proper scoping. Fill-ins (low value, low effort) wait for spare capacity. Money pits (low value, high effort) should not be done and are removed from the backlog.